**Q: Changed the grader mid-hill-climb. Keep my earlier rounds or throw them out?**

A: A before/after comparison decides that. In the Claude API eval hill-climbing workflow (`/claude-api hillclimb`), a grader fix is followed by re-grading every variant from stored outputs. Before overwriting the old grades, check two things: how many cases moved, and whether the variant ranking changed.

- If the previous best variant is still the best and its lead over the baseline (your starting version) held, the rounds stand and the loop continues.
- If the ranking flipped, or the lead collapsed to noise, the earlier rounds were tuned to the wrong signal. The workflow then shows the before/after table and proposes restarting the loop from baseline.

A variant that stays in first place but loses its lead falls in the second case.